A clause excluding liability may be limited by the law that governs the contract. Some US states restrict excluding gross negligence or willful misconduct, and unfair contract terms rules in the EU and UK, with UCTA 1977 and the Consumer Rights Act 2015 cited, constrain consumer exclusions. Both statements, flagged `[jurisdiction — verify]`, are made by the vendor-agreement-review skill in the commercial-legal plugin of Anthropic's claude-for-legal repository, under the liability exclusions item of its jurisdiction delta check.